**How invalidation works across multiple Claude cache breakpoints**

Cache invalidation in Claude prompt caching runs forward through the prompt. When a Messages API request uses several `cache_control` breakpoints, each one closing a cached segment, a change at any breakpoint invalidates that segment and everything after it. Segments that come earlier stay valid. With segments ordered as tools, system instructions, documents and conversation, editing the instructions invalidates the instructions, documents and conversation, while the cached tool definitions can still be reused.